Each trial user of a board-game rules-design assistant should get four expert consults per conversation. The developer plans to rebuild the message history without any trace of past advice once the fourth is spent.

With the Claude advisor tool (beta, header `advisor-tool-2026-03-01`), an executor model consults a stronger advisor model, and a conversation-level budget is enforced in your own client. Count the advisor calls as responses arrive. After the fourth, leave the `advisor_20260301` entry out of `tools` in later Messages API requests. The history rebuild is unnecessary, since `advisor_tool_result` blocks can stay in the messages.

One error can follow the removal. If the app sends earlier thinking blocks back, taking the tool out of `tools` can produce a 400 error. Setting `prefix_mismatch_behavior` to `"drop_block"` avoids that failure.